**A tool's schema can be cached for a day**

Tool schemas sent to Claude's `/v1/messages` endpoint can fall under the 24-hour schema cache that applies to structured outputs. The clock runs from the schema's last use, and nothing but the JSON schema is cached. Because of that, the rule against placing protected health information in JSON schema definitions reaches those tool schemas as well. The tools affected are the ones compiled through the shared grammar pipeline, a mode called strict tool use, which a tool opts into with `strict: true`.